# Troubleshooting: subagent or skill messages are missing from `stream-json` output

**Symptom.** A program reads `claude -p --output-format stream-json` output from Claude Code and sees less than expected from a subagent or from a forked skill (a skill that runs in a subagent).

**Tool calls appear, but no prose or thinking.** This is the default behavior. A forked skill, or a foreground subagent other than a fork, starts with a `user` message holding the skill's content or the subagent's prompt, and then contributes only `tool_use` and `tool_result` blocks. Pass `--forward-subagent-text`, or use the `CLAUDE_CODE_FORWARD_SUBAGENT_TEXT` environment variable, to receive text and thinking blocks as well. That is enough to reconstruct each run's transcript.

**Nothing arrives while a slash-invoked skill runs.** A forked skill started by passing `/<skill-name>` as the prompt delivers its messages together and in order once it has finished. No tool call started it, so `parent_tool_use_id` holds a value beginning with `forked-command-`. Filter on that prefix alone, since the name that follows may not match what you typed.

**The messages never arrive.** Compare your Claude Code version with these minimums:

| Messages | Minimum version |
| :- | :- |
| `tool_use` and `tool_result` blocks of a forked skill Claude starts with the Skill tool from the main conversation | v2.1.86 |
| That skill's first `user` message, text blocks and thinking blocks | v2.1.265 |
| Subagents spawned by a forked skill, and forked skills started inside a subagent or another forked skill | v2.1.275 |
| A forked skill started by passing `/<skill-name>` as the prompt | v2.1.287 |